**My terminal used to show the "200K limit isn't enforced" warning when I launched Claude Code. After updating, it's gone. Is the limit enforced now?**

The missing message doesn't tell you that, because the warning moved. Before v2.1.305, an interactive session printed it on stderr at startup. From that version on, an interactive session writes it to the debug log.

Claude Code raises this warning when `CLAUDE_CODE_DISABLE_1M_CONTEXT=1` is set but nothing caps the session at 200K. It appears on stderr in non-interactive mode with text output. In an interactive session, a background session, or a run with `--output-format json` or `stream-json`, it goes to the debug log. Capture the log with:

```bash
claude --debug
```

Then look in `~/.claude/debug/<session-id>.txt`.